`~/.claude`, the directory where Claude Code keeps its authentication token, user settings, and session history, behaves in two ways in GitHub Codespaces. Stopping and starting a codespace leaves it intact. Rebuilding the container clears it. For that reason a codespace needs the same persistence setup as any other dev container: a named volume mounted at `~/.claude`, with `CLAUDE_CONFIG_DIR` set to the same path in `containerEnv`.